A volunteer at a local history society has boxes of faded photocopies and handwritten meeting minutes, all scanned years ago on a poor machine. He would like Claude to help him read through them, but he doubts that blurry pages and cursive will come through well.

The Claude marketplace listing for the LlamaParse plugin speaks to this material directly. Among the documents where it says LlamaParse is especially helpful are low-quality scans and handwriting. The listing's stated reason is that they "need specialized document processing beyond what general-purpose models provide." That comparison is the listing's own claim.

The plugin connects Claude to the LlamaParse service for reading, searching, and pulling structured data from documents. The volunteer needs a LlamaParse account to use it.